Nobody has ever set a personal cap for a particular Claude Enterprise member, yet a limit applies to them. That limit was passed down from a default at the group, seat-tier or organization level. Changing it for everyone who shares it is not a job for code calling the Spend Limits API, since per-user overrides are the one thing that API writes. `POST /v1/organizations/spend_limits` can give this member an individual cap, whereas the shared default is edited in claude.ai Organization settings.